A finance partner finds a cost breakdown from Claude waiting in a thread, and it is due to go to the board tomorrow. Forwarding it as is would be quick.

Work from Claude Tag should be reviewed before it is used, and more closely when more is at stake, which a board document is. A result in a thread arrives without the dashboards or documents he would normally compare it against. If the request built in verification, for example by asking for linked sources, he can follow the links, files or queries Claude cited to see how it reached each number. Should the breakdown need adjusting, he reads Claude's progress checklist, the message it updates during a longer task, to see what it actually did.